**Q: Which claims go into a Zoom Video SDK JWT, and are any optional?**

Six fields are required and one is optional, according to the `ui-toolkit/web` skill of the Zoom plugin in the anthropics/knowledge-work-plugins repository. The JWT is the server-generated token used to join a session with the Zoom Video SDK UI Toolkit.

| Field | Required | Meaning |
|---|---|---|
| `app_key` | Yes | Your Video SDK Key |
| `role_type` | Yes | 0 = participant, 1 = host |
| `tpc` | Yes | Session/topic name |
| `version` | Yes | Always 1 |
| `iat` | Yes | Issued at (Unix timestamp) |
| `exp` | Yes | Expiration (Unix timestamp) |
| `user_identity` | No | User identifier |

Only `user_identity` can be left out. The skill's example route still fills it in, using `userName || 'User'`.